**`inline` mode does not refresh keys**

`inline` is the Workload Identity Federation JWKS mode on Claude Platform in which you supply the issuer's public signing keys in its configuration, and it has no automatic key refresh. Each time the identity provider rotates its signing keys, you must update the issuer configuration with the new JWKS. Without that update, all token exchanges fail signature verification.